# Quick reference: turning on an advisor and what to expect

An advisor is a stronger Claude model that the model doing the work, called the executor, can consult for plans and corrections.

## Where to enable it

| Surface | How |
| --- | --- |
| An API request | Add the advisor tool, which is in beta |
| Claude Managed Agents | Give the session an advisor |
| Claude Code | Use the advisor tool |

## Fixed overhead

Including the advisor tool puts about 1,000 prompt tokens of definition into every request, even when no consultation follows. An agent loop with many turns and prompt caching pays the cache-read price for those tokens after its first request. One-request tasks get no such relief and feel the overhead most.

## Cost when the advisor is used

One measured case shows frequent consultation. On Anthropic's internal agentic-coding benchmark, the executor was Claude Opus 5.5 at `high` effort and the advisor was Claude Fable 5.1.

- Consultations: about 1.4 per attempt, and none on 4% of attempts
- Score: 90.1%
- Cost: $2.92 USD per attempt, about 2.1 times that of the executor alone

Plotted against Opus 5.5's effort curve (its score against spend as effort changes), that point falls about on the line. More effort on the single model would have delivered about the same thing.

## A setting to leave alone

Cutting the executor's effort can stop it from asking for help. In SWE-bench Pro measurements on earlier models, a pairing that consulted on most tasks at default effort consulted on only a few at lower effort, and its score fell below that of the executor alone at default effort. When the consult rate collapses after such a change, restore the effort.